**Remove Slack Channel does not keep Claude out**

Remove Slack Channel, a Claude Tag endpoint in Anthropic's beta Organization API, is not a way to keep Claude out of a Slack channel.

```
DELETE /v1/organizations/claude_tag/slack_channels/{id}
```

The removal deletes the channel's own `enabled: false` along with its other stored settings. After that the channel inherits its settings again, and Claude's next use of the channel can set it up anew, this time with a new identifier.